An operations team has a prototype that files supplier orders through web portals. It ran fine in a disposable browser, and they want a checklist before real use.

The prototype uses the beta browser toolset in the Anthropic Python SDK (TypeScript has it too), where a driver operates the browser for Claude. Six steps come before any browser that isn't a throwaway:

1. Write a URL policy refusing each `navigate` URL that the task doesn't need.
2. Intercept requests inside the driver and test each against those same rules.
3. Give the container an egress policy, so the network stops traffic the driver can't see.
4. Confine uploads and downloads, or keep uploads off.
5. Use `confirm` to gate consequential members of the toolset.
6. Run each session's browser host in its own dedicated container or VM.

The steps matter because pages Claude reads can steer its next action.